On her first day at a logistics firm, Amara tries to start a Claude Code task that runs remotely, as she did at her last job. She gets this:

```text
Cloud sessions are disabled by your organization's policy. Contact your organization admin to enable them.
```

The message means her organization's `allow_remote_sessions` policy is off. With that policy off, cloud sessions aren't available, and neither are the commands that use them, such as `/teleport`, `/remote-env` and `/web-setup`.

Amara can keep working in a local session, and the message points her to the organization admin for enabling cloud sessions. If the denial had named a credential her session was using and ended with `Cloud sessions use your claude.ai login.`, the policy checked would be that of the organization that issued the credential.